A Claude API user profile that is active in the Cyber Verification Program can still look inactive, or show no standing at all, in the list of user profiles or in the response to an update. Those responses may report `null` or a non-`active` status. Code that needs the real standing should retrieve the individual profile and read `programs.cyber`, where `null` means the profile has no status in the program. Requests sent with `user-profiles-2026-09-04` or an earlier beta header do not receive `programs`.